**Q: Claude Tag credits in 2026: how much, and for whom?**

Anthropic's September 14, 2026 article "How healthcare organizations use Claude Tag" described a credit offer for Claude Tag (beta), the product that brings Claude into Slack as a teammate. Enterprise organizations that activated Claude Tag and linked it to GitHub received $25,000 in Claude Tag credit. For Team organizations with 10+ seats, the amount was $2,500. The offer named both steps, activation and the GitHub link, as conditions. The credits were time-limited: the article noted that they would expire on October 1, 2026.